**Q: What kind of work do SWE-bench Pro and Terminal-Bench 3 actually represent? I want to know whether Anthropic's upgrade numbers apply to my app.**

Both follow the same setup in Anthropic's Claude upgrade measurements: an agent gets one written task, works on it alone, and tests check the result. For SWE-bench Pro, Anthropic used a subset whose scores are not comparable to the public leaderboard.

The size of the saving depends on the work, and benchmark figures can run higher than what other workloads see. Moving from Claude Opus 5 to Claude Opus 5.5 cut cost per solved task by 78% on the SWE-bench Pro subset, while the saving on typical workloads is 40%. Measure score and cost per completed task on your own traffic before you switch.